**Before I wrap my Claude calls in a retry library: what's the maximum number of attempts the stock Java client already makes, and for what?**

Three. Out of the box, the Anthropic Java SDK makes the first attempt and then retries up to two times. It does so for these failures:

- connection errors and timeouts
- 408 Request Timeout
- 409 Conflict
- 429 Too Many Requests
- 5xx server errors

One exception affects that list. When a response carries an `x-should-retry` header set to `true` or `false`, the SDK follows the header instead of the status. Account for the built-in behavior before adding a wrapper, since each call that your wrapper makes can itself involve three attempts. If a different count is all that you want, `maxRetries` on the client builder sets it.